**How does my custom status bar script in Claude Code actually get information about the session, and how does it hand text back?**

Through standard input and standard output. The status line is the customizable bar at the bottom of Claude Code, and each time Claude Code runs your script it sends JSON session data on stdin. Whatever the script prints to stdout is what appears in the bar. A small Bash version that uses `jq`, a command-line JSON parser you may need to install:

```bash
#!/bin/bash
input=$(cat)
MODEL=$(echo "$input" | jq -r '.model.display_name')
echo "[$MODEL]"
```

Here `cat` collects the JSON from stdin, `jq` extracts the model's display name, and `echo` produces the text that Claude Code displays.